**Local allow rules ignored inside a container**

Gabriel runs automated refactors by mounting a git worktree into a container and calling `claude -p` inside it. The worktree's `.claude/settings.local.json` lists allow rules for his build commands. After an image rebuild with a newer Claude Code, those rules seemed to have no effect.

Folder trust explains it. Claude Code 2.1.325 (November 13, 2026) changed `-p` and SDK runs in a worktree or submodule mounted into a container: allow rules from `.claude/settings.local.json` apply only once the folder is trusted.

Gabriel's setup matches every condition, since it is a `-p` run, the folder is a worktree and it is mounted into a container. A submodule or an SDK run would be treated the same way. He needs the folder to be trusted before the local allow rules take effect.